If one member of a Claude Team or Enterprise organization runs out of allowance for Claude Agent SDK usage while a teammate has some left, the remainder can't be handed over. Admins can't combine members' amounts into an organization-wide pool either. The reason is that the Agent SDK monthly credit, available from June 15, 2026, is tied to individual accounts and is claimed separately by each eligible person.